Every Claude call in a recruiting-software company's backend passes through one wrapper, and that wrapper targets an Amazon Bedrock application inference profile. The team plans to onboard a staffing agency by adding the agency's project ID and leaving the wrapper otherwise untouched.

That combination isn't allowed. The agency is joining Enterprise Frontier Safeguards (EFS), which keeps retained prompts and responses in customer-controlled storage and isolates each end customer in a Bedrock project. A request that names an end customer's project can't use an application inference profile.

Dropping the project is not a fix, because such a request can be served without EFS and raise no error. The team gives EFS traffic its own path without the application inference profile. In the Anthropic Python SDK, such a call uses `AnthropicBedrock`, sets `model="us.anthropic.claude-fable-5-2"`, passes `user_profile_id`, and sends the project ID in the `X-Amzn-Bedrock-ProjectIdentifier` header.